Targeting a LinkedIn audience by job title, function, seniority, industry or company from Claude is among the tasks listed for one component of a marketplace plugin. The same component handles sponsored content, text ads, Company Page posts, dark posts, campaign groups and campaigns, which its description also calls ad sets. That component is `linkedin-ads`, part of Social Ads by OG.